A school district's IT developer wants a recorded announcement played into a staff meeting. She has the sound file and asks which bytes to pass along and what to declare about them.

The virtual microphone example in the Zoom plugin for Claude (anthropics/knowledge-work-plugins), for the Zoom Windows Meeting SDK, opens the WAV file in binary mode and skips the 44-byte standard WAV header so that reading starts at the audio data. It then sends chunks through `audio_sender_`, the `IZoomSDKAudioRawDataSender` stored in `onMicInitialize`:

```cpp
std::ifstream file(audio_source_, std::ios::binary);
file.seekg(44, std::ios::beg);

file.read(buffer.data(), chunkSize);
std::streamsize bytesRead = file.gcount();

SDKError err = audio_sender_->send(buffer.data(), bytesRead, sampleRate, ZoomSDKAudioChannel_Mono);
```

`ZoomSDKAudioChannel_Stereo` is the alternative channel value. The example warns that the audio parameters must match the WAV file, so she checks her recording's sample rate first.